Updating the record of connected tools in the corporate-legal plugin (from Anthropic's claude-for-legal repository) does not require repeating the whole setup interview. The `## Available integrations` table in the plugin's CLAUDE.md config file can be rewritten on its own, after Claude re-runs just the Part 0 "What's connected?" check and skips everything else. The cold-start-interview skill prescribes this shorter path when it is invoked with the `--check-integrations` flag:

```
/corporate-legal:cold-start-interview --check-integrations
```